# How to test a newer Claude model before switching to it

A new release in a Claude model family can raise or lower what a workload costs per task, so treat the switch as an experiment with five steps.

1. **Check data retention requirements.** Some models, Claude Fable 5.2 among them, have them. Find out before you try the model.
2. **Work through the model's migration guide.** Swapping the model ID and leaving everything else alone can cause errors.
3. **Audit your prompts** against the new model.
4. **Sweep effort.** The `effort` parameter sets how much thinking, tool calling and self-verification the model does. Both the default level and the amount of thinking at each level can differ from the model you run today, so your old setting needs retesting.
5. **Compare score and cost per completed task** with your current model's figures.

## Choosing the unit for step 5

Divide spend by solved tasks instead of comparing token prices. On Claude 4.7 and later models, identical text costs about 30% more tokens, which means a per-token comparison makes the newer models look more expensive by construction.

## What result to expect

Published savings cover a wide range because they depend on the kind of work:

| Upgrade | SWE-bench Pro subset, per solved task | Broader estimate |
| --- | --- | --- |
| Claude Opus 5 to Claude Opus 5.5 | 78% less | 40% on typical workloads |
| Claude Sonnet 5 to Claude Sonnet 5.5 | 87% less | Up to 30% for most work |

The SWE-bench Pro subset is a coding benchmark in which an agent works alone on one written task and tests check the result. The gap between the two columns is why step 5 uses your own tasks.